# How to Configure Marketplace and the Server for a Zoom App

A Zoom App, a web app running inside the Zoom client, depends on settings in Zoom Marketplace and on variables in its server environment. These steps follow the zoom-apps-sdk skill in the partner-built Zoom plugin from Anthropic's knowledge-work-plugins repository.

**1. Allow the domain.** Open the app in Marketplace, choose the Feature tab, and under Zoom App find Add Allow List. Enter the domain, such as `yourdomain.com` for production or `xxxxx.ngrok.io` for development. Skipping this step stops the app from loading, and the Zoom client displays an empty panel without any error message.

**2. Enable scopes.** SDK capabilities need matching OAuth scopes, which are added on the app's Scopes tab. The skill lists eight capabilities that all require `zoomapp:inmeeting`: `getMeetingContext`, `getUserContext`, `shareApp`, `openUrl`, `sendAppInvitation`, `runRenderingContext`, `authorize` and `getMeetingParticipants`. When a scope is absent, the capability either fails silently or throws an error. Adding scopes later means that users must authorize the app again.

**3. Set five environment variables.**

| Variable | Purpose | Value comes from |
|---|---|---|
| `ZOOM_APP_CLIENT_ID` | App client ID | Marketplace, App Credentials |
| `ZOOM_APP_CLIENT_SECRET` | App client secret | Marketplace, App Credentials |
| `ZOOM_APP_REDIRECT_URI` | OAuth redirect URL | The server URL plus `/auth` |
| `SESSION_SECRET` | Cookie signing secret | A generated random string |
| `ZOOM_HOST` | Zoom host URL | `https://zoom.us`, or `https://zoomgov.com` |